# Coverage map: where each event becomes visible to Inference hooks

Inference hooks send a Claude Enterprise organization's AI security server several kinds of request, called frames, and wait for an allow or deny verdict. This map shows which frame exposes which event and where gaps remain.

| Event | Frame to inspect | Limits |
| --- | --- | --- |
| A member uploads a covered file | File frame (`type` `"file"`), sent before storage and before Claude gets the file | Beta; needs **Check files** on; **Test connection** sends none |
| Conversation so far | Prompt frame sent before the model call | Not repeated in the tool call frame |
| Claude produces tool calls | Tool call frame | Some calls might be left out; a response with only those yields no frame |
| Code in the code execution tool calls a tool | A separate tool call frame, sent before the calls run | Distinct from the frame for Claude's own calls |
| A tool returns output | A later prompt frame, normally a `tool_result` block | Visible only once sent back to Claude; some results become placeholders or are dropped |

A few details affect how the rows fit together.

The file frame has a `file` object in place of `messages` and `model`. It uses the same endpoint, headers and signature as the rest, and its single verdict decides the upload.

The tool call frame contains arguments only. Its `messages` array holds the `assistant` message Claude just wrote, with any `text` blocks and a `tool_use` block for each listed call in the model's order. Read the final entry, since earlier messages may be added ahead of it in future. The frame shares `session_id` with its prompt frame where that is set, but has a separate opaque `request_id`.

In Claude Code and Cowork, output that arrives while Claude is working on something else can show up in a `text` block of a `user` message.